**Q: What stops the initiating-coverage skill from cutting corners on such a long final document?**

Explicit instructions are its safeguard. For Task 5 (Report Assembly), the initiating-coverage skill in Anthropic's anthropics/financial-services repository tells Claude to use its full token budget and to write every section completely. It names three stand-in phrases that Claude must never write: "This section would include...", "Charts would be inserted here..." and "See financial model for details...". Claude is instead to write the actual section, insert the actual charts, and extract and include the details. Skipping sections because of length and abbreviating to conserve tokens are both forbidden. The skill's stated aim is a report "indistinguishable from JPMorgan/Goldman Sachs research".